**Q: Where's the schedule for Skills Over MCP meetings? Can I see the topics beforehand?**

Go to meet.modelcontextprotocol.io, which is where the Skills Over MCP Working Group publishes its meetings. This is the Model Context Protocol (MCP) group responsible for how agent skills are discovered, distributed and consumed through MCP. You can see the topics ahead of time, since agendas are posted in advance per MCP meeting policy. The recurring meeting is a 60-minute Working Session on Tuesdays, open to all participants. It starts at 9:00 AM Pacific by default and is occasionally scheduled earlier for non-US time zones, which makes the published listing worth checking.